The CSV fallback of the tax-season-organizer skill, in Anthropic's small-business plugin, lists the menu path for exporting a profit and loss report (P&L) as CSV from three ledgers. Claude asks the user for this export if a connector is unavailable. The paths are:

- QuickBooks: Reports → Profit & Loss → Export
- Xero: Reports → Profit and Loss → Export
- Zoho Books: Reports → Profit and Loss → Export

Xero and Zoho Books share the same path, while QuickBooks writes the report name with an ampersand.